An end-of-shift update that shrank from 1 hour to 5 minutes each day was one outcome reported by startups using Claude in Slack. Recurring reporting prep went from days to hours, and a client ask became a no-code solution in less than 1 hour. On the engineering side, a Slack mention led to an open pull request in 21 minutes, a Slack question reached production in 2 days, and 134 pull requests were merged from Slack threads. Anthropic collected these figures in the Claude Tag guide for startups, dated November 13, 2026.